**I disabled Artifact presence ten minutes ago, but a coworker says she can still see who's in the artifact. Did the setting not save?**

Most likely it saved, and her tab was already open when you made the change. Artifact presence is the Claude Team and Enterprise setting, in Organization settings > Artifacts, that shows who else in the organization has an artifact open and the live activity in it.

Turning it off reaches users on two timelines. New page loads get the change right away, while tabs that are already open pick it up within an hour. She can load the page again or wait out the hour.